**Reference: The 19 Tools of the Datasite Plugin for Claude**

The Datasite plugin, found in the Claude marketplace, connects Claude to a Datasite virtual data room so that an M&A (mergers and acquisitions) data room can be run from Claude. It provides 19 tools. The grouping below sorts them by the verb that begins each name; the marketplace listing itself gives them in alphabetical order.

| Leading verb | Tools | Count |
|---|---|---|
| get | `getAccessControl`, `getMembers`, `getProjectOverview`, `getQAStatus` | 4 |
| list | `listFolderContents`, `listProjects`, `listSubscriptions` | 3 |
| update | `updateContent`, `updateMembership`, `updatePermissions` | 3 |
| manage | `manageQuestion`, `manageRole` | 2 |
| accept | `acceptDisclaimer` | 1 |
| create | `createContent` | 1 |
| grant | `grantFeatureAccess` | 1 |
| invite | `inviteUser` | 1 |
| search | `searchDocuments` | 1 |
| setup | `setupProject` | 1 |
| upload | `uploadContent` | 1 |

Three names end in `Content`: `createContent`, `updateContent` and `uploadContent`. Three others contain the word `Project`: `getProjectOverview`, `listProjects` and `setupProject`.

Users of the Datasite plugin state what they want in natural language. The tasks they can ask Claude to carry out this way are setting up folder structures, inviting users, searching documents, tracking buyer Q&A (questions and answers with buyers) and auditing data room readiness. Two of those tasks share their wording with a tool name: inviting users with `inviteUser`, and searching documents with `searchDocuments`.